"Restrict verified-domain connectors to your enterprise" and domain claiming do different jobs in Claude Enterprise. The setting leaves every Claude account where it is and ensures that only accounts in the Enterprise organization can connect supported connectors using an email address on a verified domain. Domain claiming acts on the accounts themselves: it closes existing personal Claude accounts on the organization's domain and lets each person bring what they can into the Enterprise workspace.